**How do I tell Claude that a tool call went wrong?**

*Sometimes my backend throws, and sometimes the call itself is invalid.*

Both cases use the same mechanism in the Claude API: answer the call with a `tool_result` block and set its optional `is_error` field to `true`. The error message can go in `content`:

```json
{
  "role": "user",
  "content": [
    {
      "type": "tool_result",
      "tool_use_id": "toolu_01A09q90qw90lq917835lq9",
      "content": "ConnectionError: the weather service API is not available (HTTP 500)",
      "is_error": true
    }
  ]
}
```

A failure never excuses a missing result. The replying `user` message holds one `tool_result` for every `tool_use` block (tool call) in Claude's response, successes and failures alike. Claude might respond to an error by calling the tool again with a new `tool_use` block, so cap the number of retries that your loop allows.